The scale factor in a Claude API computer use integration is the ratio that the application applied when it resized a screenshot. It has to be kept after the image is sent. Claude expresses coordinates in the pixel space of the full-display screenshots that it receives, which differs from the real screen once a resize has happened. Converting with the stored factor maps each returned coordinate to the matching position on the actual display.